**Using a personal skill or command in any Claude Code project**

Typing `/skill-name` or `/command-name` can work in every project on your machine, provided the skill or command is stored globally. Claude may also pick it up without the slash when the task matches. Nothing about the file format changes, since it follows what projects use in `.claude/skills/` and `.claude/commands/`. Only the location differs: Claude Code reads personal skills from `~/.claude/skills/` and personal commands from `~/.claude/commands/`.